Suppose a Java class used for Claude structured outputs keeps its data in `private` fields and exposes one through an accessor with an unconventional name, such as `myValue()`. The Claude Java SDK normally works out JSON schema property names from the getters, turning `getMyValue()` into `"myValue"`. For an accessor outside that naming pattern, place Jackson's `@JsonProperty` annotation on the method.

```java
static class Example {
    private String myValue;

    @JsonProperty
    public String myValue() {
        return myValue;
    }
}
```